To learn that a Claude Managed Agents session hit a refusal, watch for the event that marks the session going idle. Because a classifier's decline closes the turn and idles the session, the report comes through that change of status. The event's name is `session.status_idle`, so a handler for it is the place to put refusal detection for a Managed Agents integration.